**Q: What's the alternative to stuffing sales rows into the prompt when I want Claude to compute aggregates over them?**

Upload the file through the Files API and give the model the `code_execution_20260120` tool instead of placing the rows in context.

The in-context route did poorly in Anthropic's August 19, 2026 test, which asked 25 aggregate questions over a 1,862-row CSV on Claude Sonnet 5 and Claude Opus 5 with exact-match grading. It could not complete at the default thinking setting, so the test ran with thinking disabled, a 4,000-token output cap, and no prompt caching. Under those conditions, Claude Sonnet 5's three in-context runs answered 6, 7, and 7 questions correctly, a mean of 26.7%.